# Worked example: moving a redirect URI on a live Linked billing app

A team runs a live Linked billing app (Claude Platform OAuth, beta), through which customers link their organizations and are billed for requests. The team's organization doesn't have invoiced billing, so changes go to review. The homepage is on `example.com`, which is proven. The team wants its redirect URI on `auth.example.org`.

**Saving the edit.** Because a redirect URI changed, the Claude Console checks every domain of the app. It does this only for homepage or redirect URI changes. `example.com` is covered and the new domain isn't, so the dialog box names the new one. After such a change a redirect URI may sit outside the homepage's domain, provided the organization proves that domain.

**Waiting for DNS.** The team adds the TXT record, but **Check** leaves the domain at **Not proven** because the DNS change hasn't taken effect. They close the dialog box and make the identical edit the next day. The Console shows the same record, which is valid for 30 days from its first display. It now reads **Proven**, and they click **Save and send**.

**During review.** **Who can link** falls back to **Test users only**. The **Test users** list returns with its former members, and the team can add or remove people. One linked customer with a $200 USD monthly spend cap keeps it.

**The result.** Anthropic approves, so any eligible customer can link again, the list is hidden, and the testing cap rules end. A rejection would have set the status to **Not approved** and left those restrictions running.